If a Claude request with a web tool returns `400 Bad Request` on Microsoft Foundry, check the tool version against the deployment's hosting option. Azure-hosted deployments reject anything later than the basic versions. One fix is to move to a deployment hosted on Anthropic, where later versions are available. The other is to stay on Azure, do without cache bypass, dynamic filtering and response inclusion, and specify `web_search_20250305` for web search and `web_fetch_20250910` for web fetch.